**Azure-hosted Foundry: included and excluded models**

Microsoft Foundry (hosted on Azure) lists fewer models for background compaction than any other platform. This Messages API beta, which requires `compact-2026-09-04`, creates a summary while the conversation continues.

- **Listed (7):** Claude Opus 5.5, Opus 5, Opus 4.8, Sonnet 5.6, Sonnet 5.5, Sonnet 5, Haiku 5.5
- **Not listed:** every Claude Fable and Claude Mythos model, plus Opus 5.6, Opus 4.7, Opus 4.6 and Sonnet 4.6